A short card that shows up after a reply, inside the tool a member is already using, is how Claude Enterprise asks that member for feedback. The card's audience, timing, and placement are decided by admins, who are also able to customize the questions or remove them. Anthropic's name for this feature, generally available as of October 28, 2026, is in-app surveys.